SEP-2640 is the Skills Extension proposal for the Model Context Protocol (MCP). Its status is Final, and it was merged on September 13, 2026. The Skills Over MCP Working Group counts it among its completed milestones and maintains the official Skills extension, identified as `io.modelcontextprotocol/skills`, in the modelcontextprotocol/ext-skills repository.